A caterer has used the same quote layout for years, with an awkward table and dated headings. She uploads it and asks for a bid on a wedding reception, half expecting to get back something sleeker.

The proposal-builder skill in Anthropic's Small Business plugin is meant to hand back her own layout. Its gotchas file, which lists proposal mistakes to avoid, counts producing a cleaner, more modern design than the owner's as one of them. Claude is told to match the template exactly, including the parts that could be improved. The reasoning is that a proposal that doesn't look like the owner's other proposals gets rebuilt by hand, which is the very work the skill exists to remove. The file sums it up as "Familiar beats better." Suggestions for improving the template are still allowed, but Claude should offer them separately, after the proposal is out the door.